Matching answers to questions by their position in the log would go wrong in this run: two Uber questions were printed first and two Lyft questions after them, yet the answers alternated between the tools, starting with `uber_10k`, then `lyft_10k`, then `uber_10k` again and finally `lyft_10k`. The run is the Uber and Lyft investments comparison made with `await sub_question_query_engine.aquery(...)`. That object is a LlamaIndex `SubQuestionQueryEngine`, an engine that decomposes a multi-document query, used in Python with `claude-opus-5-5` in the Claude Cookbook notebook "SubQuestionQueryEngine", published March 1, 2024.